# Questions administrators ask about managing Claude Desktop on 3P

**We have no MDM (mobile device management) system. Can we still manage Claude Desktop on third-party (3P) centrally?**
Yes, the Enterprise Admin Console doesn't need an MDM profile. Anthropic hosts the configuration as part of your organization's settings on claude.ai. When a user signs in with their work account, the app downloads the settings that apply to them.

**Does using the console make existing profiles irrelevant?**
No. A profile that is on the device can still decide some settings, and it can keep the device off the console.

**We already manage standard Claude Desktop. Does the 3P app look somewhere else for policy?**
It reads the same managed-configuration sources as standard Claude Desktop. Keys scoped to standard deployments are ignored by Claude Desktop on 3P, with the exception of `forceLoginOrgUUID`.

**Where does the app look on Linux?**
Managed configuration comes from `/etc/claude-desktop/managed-settings.json`. Local, per-user configuration comes from the directory `~/.config/Claude-3p/configLibrary/`.

**For configuration on the device, do we have to write profiles and registry policies by hand?**
You can write them yourself, but most settings are easier in the in-app configuration window at **Developer → Configure Third-Party Inference…**. The window validates the values you enter and shows the requirements for each provider. It also exports straight to a `.mobileconfig` file for macOS or a `.reg` file for Windows.